Getting Claude's written answer out of a batch result in TypeScript takes two checks: the result's type must be `succeeded`, and a content block's type must be `"text"` before its `block.text` is read. With the Message Batches API, those blocks sit in `result.result.message.content`, inside the response message at `result.result.message`. This loop collects the text from the created batch `messageBatch`.

```typescript
const texts = [];
for await (const result of await client.messages.batches.results(
  messageBatch.id,
)) {
  if (result.result.type !== "succeeded") continue;
  for (const block of result.result.message.content) {
    if (block.type === "text") texts.push(block.text);
  }
}
```